A PDF on disk becomes a reusable reference for Claude once it has been opened in binary mode and sent to Anthropic along with its filename and MIME type. In Python, the call that does this is `client.files.upload`, part of the Files API:

```python
uploaded = client.files.upload(
    file=("document.pdf", open("/path/to/document.pdf", "rb"), "application/pdf"),
)
file_id = uploaded.id
```

Later API calls pass `file_id` in place of the document's content. The transfer is one-way: an uploaded file reports `downloadable` as `false`, which means the Files API will not return it as a download.